**How can I tell that advice was cut off?**

*Terse question: advisor tool, `max_tokens` set in the tool definition. Which signal marks a truncated consultation, and is the main model aware?*

Look at the advisor result block. When a call to the Claude API's beta advisor tool reaches the `max_tokens` cap from the tool definition, that block carries `stop_reason: "max_tokens"`. The executor, which is the model named in the request's top-level `model` and the one that asked for guidance, is informed as well. It sees the advice with a truncation note appended. The cap bounds the advisor's thinking and text together on each call, so thinking tokens count toward reaching it. If the signal shows up often, you can raise `max_tokens` in the `advisor_20260301` entry.